A backend engineer named Tomasz is tired of pasting background into a chat window before an AI model can help him. The relevant details already live in his team's tickets, project plans, written specs and the other tools his team has hooked up.

Linear's Claude Marketplace listing describes an arrangement that uses that existing material. Linear is a product development system for engineering, product, and design teams, and Claude is available inside it through Linear Agent. According to the listing, "With Claude in Linear Agent, teams can build using context from their issues, projects, documents, and connected tools." For Tomasz, those four sources cover where his background sits: issues hold the individual tasks, projects group them, documents carry the specs, and connected tools bring in what lives outside Linear itself.